Specific things a user should investigate or fix after reviewing a TRES Finance report are gathered under action items, a group that appears only when such things exist. Just before them come the largest transactions, the top holdings and the biggest movers, grouped as notable items. Claude gets both categories from `tres-report-analyzer`, the XLSX report analysis skill of the TRES Finance plugin for Claude Code, where they are the third and fourth parts of the findings format.